# Code review: validating input for the Claude API's Create a Memory endpoint

This Python helper checks a request body before it goes to the beta endpoint `POST /v1/memory_stores/{memory_store_id}/memories`, which takes a `path` and the memory's text as `content`.

```python
def ok(path, content):
    return path.startswith("/") and content and len(content) <= 100_000
```

**Comment 1.** The truthiness test on `content` blocks `""`, which is the documented way to create an empty memory.

**Comment 2.** The size limit is 102,400 bytes of UTF-8 (100 kB). The helper counts characters and uses the wrong number.

**Comment 3.** A leading `/` is only one path rule. A path also needs 1 to 20 segments, none of them empty, `.` or `..`. It must match `^(/[^/ ]+)+$`, have a length of at least 2 and stay within 1,024 bytes.

**Comment 4.** Unicode is unchecked. The path must be in Normalization Form C and free of control characters, format characters, U+2028 and U+2029.

Suggested revision, for string content:

```python
import re
import unicodedata

def ok(path: str, content: str) -> bool:
    segments = path.split("/")[1:]
    return (
        re.fullmatch(r"^(/[^/ ]+)+$", path) is not None
        and 1 <= len(segments) <= 20
        and all(s not in ("", ".", "..") for s in segments)
        and len(path.encode("utf-8")) <= 1024
        and unicodedata.normalize("NFC", path) == path
        and not any(
            unicodedata.category(c) in ("Cc", "Cf") or c in "\u2028\u2029"
            for c in path
        )
        and len(content.encode("utf-8")) <= 102_400
    )
```

**Comment 5.** Normalization concerns the path. The server hashes content bytes without normalizing them, so any local SHA-256 compared with the returned `content_sha256` must use the exact UTF-8 bytes that were sent.